`timeout_error`, `thread_limit_error`, `program_error` and `unknown_error` are the `result.error.type` values that Claude Managed Agents (beta) reports on `workflow_run.status_ended` for a failed dynamic workflow run:

- `timeout_error`: the run's lifetime passed.
- `thread_limit_error`: the run went over its thread limit.
- `program_error`: the workflow failed.
- `unknown_error`: the server couldn't continue the run, the run exceeded one of the server's further limits on a workflow, or the session terminated on an unrecoverable error.

The list is open to additions. With an unrecognized value, `result.type` remains `"error"`, and the client should record a generic failure.